**Replacing an app secret that has changed**

Kwame administers a vendor account and has just generated a new secret for the app that Claude Code uses. He exports it as `MCP_CLIENT_SECRET`, runs the login again and waits for it to be picked up. Nothing changes, and no prompt appears.

For an MCP (Model Context Protocol) server, Claude Code accepts the OAuth client secret only when the server is added. Authenticating with `claude mcp login` or from `/mcp` uses the stored secret, doesn't prompt for one and doesn't read `MCP_CLIENT_SECRET`.

To add or change the secret later, Kwame removes the server and adds it again with `--client-secret`:

```bash
claude mcp remove my-server
claude mcp add --transport http \
  --client-id your-client-id --client-secret --callback-port 8080 \
  my-server https://mcp.example.com/mcp
```

He must use the same `--scope` in the new `claude mcp add` command as the server had before.